`"error"` and `"drop_block"` are the only two values of `prefix_mismatch_behavior`, a beta Claude Messages API field inside `thinking.block_binding` (header `thinking-binding-controls-2026-08-01`). They apply to preserved thinking when earlier turns were rewritten: `"error"` fails the request, and `"drop_block"` loses the reasoning after the edit point. The field name has to be spelled exactly as shown.

```json
"thinking": {"type": "adaptive", "block_binding": {"prefix_mismatch_behavior": "error"}}
```